**Missing or late replies from a Claude Managed Agents agent**

A client that sends a message and sees no text come back may be meeting normal behavior of Claude Managed Agents sessions created with `async_tools={"type": "enabled"}`. The reply can be held until one of the agent's scripts produces output. It can also never show up on the stream as a message, because text that shares a response with starting or awaiting a script might not be emitted as its own event. Sending a message that requests a report raises the chance, without guaranteeing it, of receiving an `agent.message` while scripts remain open.